Seven separate skills divide up the portfolio work in one Claude marketplace plugin. Routing goes to `ac360-capability-router`, benchmark choice to `guided-benchmark-selection`, and portfolio construction to `guided-portfolio-builder`. Opportunity checks belong to `portfolio-observations-and-opportunities`, reviews to `portfolio-review`, capital gains distribution exposure to `tax-and-capital-gains-analysis`, and modeled performance to `wealth-projections`. Together these seven make up what is included in the BlackRock Advisor Center plugin.